After a Terraform run on Claude Managed Agents on Amazon Bedrock stops with `Cannot tell whether the resource exists`, look at two arguments in the Anthropic provider block. Confirm that `aws_region` is a region where your account has Claude Managed Agents and that `workspace_id` names an existing Bedrock project, then retry. Dropping the entry from state is appropriate solely for a resource that no longer exists, and the command for that is `terraform state rm`.